Hoping for answers with no deliberation at all, the maker of a beekeeping logbook deleted the reasoning line from her TypeScript request to Claude Opus 5.6. She wonders whether that switched it off or whether she needs an explicit off value.

Neither route works on that model. On the Claude API, Opus 5+ and Sonnet 5+ apply adaptive thinking when a request omits the `thinking` parameter, so this call still thinks adaptively:

```typescript
const stream = client.messages.stream({
  model: "claude-opus-5-6",
  max_tokens: 64000,
  messages: [{ role: "user", content: "Summarize this hive inspection" }],
});
```

An explicit off value would break the call. Claude Opus 5.6, Claude Sonnet 5.6 and Claude Opus 5.5 accept adaptive thinking and nothing else, so `disabled` gets a 400 and `budget_tokens` does too. She can leave the request as it stands or write `thinking: {type: "adaptive"}` to make the default visible.